**Q: I stream on Twitch and LinkedIn as well as YouTube. Am I right that the Restream plugin for Claude only covers YouTube?**

No, its coverage is wider than that. According to its listing in the Claude marketplace, the Restream plugin lets you schedule, broadcast and manage live streams across 30+ platforms directly from Claude. The listing names YouTube, X, LinkedIn and Twitch as examples, so all three of your platforms appear among them. The count of more than 30 platforms is the listing's own claim, and the four named services are given as illustrations of that larger set.